Once you have checked Claude's edits in VS Code and are satisfied with them, the next step is usually getting them into version control. With the Claude Code extension, you can leave that to Claude by telling it in the chat panel to commit the edits, or by asking it to open a pull request. This comes after the review is finished.